A practice manager at a law office, Ruth, finds training material written by a venture investor and hesitates. She assumes it was only picked up by tech startups and asks who else has used it.

The material is Airtree's internal onboarding course for Claude Cowork, a product offering agentic capabilities for non-technical knowledge work. Airtree, a venture capital firm, published it through its Open Source VC library so any team could use it. Partner Jackie Vullinghs told Anthropic that at the time of the interview the course had been downloaded 700-plus times. The downloads came from individuals at startups, scaleups, other funds, legal firms and huge enterprise companies. Vullinghs took that spread as a useful reminder that the desire to get up to speed on these tools cuts across company stage, sector and roles.